**When a credential is both a variable and a file**

Some cloud credentials come in more than one part. For Claude Models on Google Cloud (Google managed), `GOOGLE_APPLICATION_CREDENTIALS` is a variable that names a file, so a self-hosted Claude Managed Agents server that authenticates this way needs the variable and the file. Passing every variable and file of the credential to the server is the method for a Docker Compose install. Kubernetes installs differ and rely on the cloud's workload identity.